A retail chain's operations lead, Ingrid, has made several add-ons available to staff who use Claude. She wants to learn which ones were used on a particular day, and for the installable ones, whether people also ran them.

The Claude API's organization analytics endpoints report this separately for connectors, skills and plugins:

```
GET /v1/organizations/analytics/connectors
GET /v1/organizations/analytics/skills
GET /v1/organizations/analytics/plugins
```

Get Connector Usage returns per-connector usage for a given day, and Get Skill Usage returns per-skill usage for a given day. Both use cursor-based pagination, where a cursor marks the place at which the next page of results begins. Get Plugin Usage returns per-plugin install and invocation usage for a given day, with pagination, so it speaks to both halves of her second question: installing and running. All three describe one day at a time rather than a date range.